**Can better prompting replace meta-summarization for Claude legal summaries?**

*I figure any summarization problem can be fixed by rewording the prompt. Why would I bother with a multi-stage pipeline?*

Rewording cannot make an oversized document fit. Meta-summarization, which means summarizing chunks separately and then having Claude combine those summaries, is an advanced strategy for complex scenarios that goes beyond standard prompt engineering techniques.

It becomes essential in two situations: when a document exceeds Claude's context window, and when you summarize multiple related documents together. If the entire document fits in the context window, the technique is optional, and a single request can do the job. Even then it can be worth trying, because a meta-summary often captures additional important details that a single-summary approach missed.